**Our SSH host's launcher runs its own Claude Code, within the allowed version range, yet we see `Your organization's launcher started a different Claude Code version`. What else is checked?**

Claude Desktop on 3P checks more than the number. Before sending the first message to a release other than the one it passed, it confirms that Claude Code received the `--settings` and `--managed-settings` options and that Claude Code's usage analytics are off. When one of these checks fails, it stops the process and shows that card.

Read the card's details, which say which check failed. Then make sure your corporate launcher forwards every option and every environment variable it receives to its copy of Claude Code.